**Q: Claude Fable 5.2 still bills $10 in and $50 out per million tokens, right? I copied those numbers into my cost estimate.**

No, those were Claude Fable 5.1's launch prices. Claude Fable 5.2 lists lower: $8 USD per million input tokens and $40 USD per million output tokens.

If you use prompt caching, update those lines of the estimate too. Storing a prefix in the cache (a write) costs $10 per million tokens with the 5-minute duration and $16 per million with the 1-hour duration. Reusing a stored prefix (a read) costs $0.20 per million tokens on Claude Fable 5.2. The matching Claude Fable 5.1 launch figures were $12.50, $20, and $0.25.